**`bedrock-2023-05-31`: a body field in cURL, a header in Rust**

`bedrock-2023-05-31` is an API version string for Claude on Amazon Bedrock's `bedrock-runtime` endpoint, and its place depends on the caller. A raw InvokeModel request made with cURL carries it inside the JSON body:

```json
{
  "anthropic_version": "bedrock-2023-05-31",
  "max_tokens": 1024,
  "messages": [{"role": "user", "content": "Hello, world"}]
}
```

The Anthropic Rust SDK takes it as a default header on the client builder, where it is required for models numbered 4.6 or lower:

```rust
.default_header("anthropic-version", "bedrock-2023-05-31")
```

The body key has an underscore, and the header name has a hyphen.